No credential on a file does not rule out that it came from Claude. Supported images, video, and audio from the Claude API's code execution sandbox are downloaded with a C2PA Content Credential, but that signed manifest disappears if someone screenshots the image, converts it from PNG to JPEG, re-encodes it, or strips its metadata. To check a credential that is still present, open the file in a C2PA-compatible verifier, for example the open-source command-line utility c2patool.